**`storage_verification_failed` and its Console counterpart**

`storage_verification_failed` is an error code that an Admin API attach can return for an Enterprise Frontier Safeguards (EFS, beta) Google Cloud Storage bucket. Follow what `error.details.failed_checks` says, and contact your Anthropic account team before you register another bucket. The Claude Console has a matching rule for the case where Anthropic refuses your bucket as you save the workspace: get in touch with the account team before connecting a different one.